**Can I give my new MCP server its own proxy settings on our Claude Enterprise tunnel? I was about to paste in a fresh `upstream` block with a key literally named `upstream.tls.include_system_cas`.**

Hold off on both ideas. Every route on the tunnel shares one set of proxy settings, so any edit has to preserve what your other servers rely on. If an `upstream` key exists, add to it instead of creating a second one.

The dots in a setting name stand for nesting. On Docker Compose, in `config/mcp-proxy.yaml`, that setting looks like this:

```yaml
upstream:
  tls:
    include_system_cas: true
```

If you deploy with the chart, the same structure goes under `gateway.config` in your chart values:

```yaml
gateway:
  config:
    upstream:
      tls:
        include_system_cas: true
```